CarPlay, the web, Claude Desktop, and Claude for iOS and Android are the places where a user on a Pro, Max, Ultra or Team plan can speak a request for a presentation, document or spreadsheet update and continue the conversation as Claude handles it. That platform list comes from Anthropic's December 11, 2026 announcement of a beta, "Give Claude tasks in voice mode."